An infrastructure engineer at Anthropic notices that updates to the public anthropics/claude-code-playground repository are made by hand, and thinks a nightly job could copy the changes across and save a maintainer some time.

CONTRIBUTING.md tells staff not to build this: "Do not add CI jobs, bots, webhooks, hooks or scheduled tasks that push to, or open pull requests against, the public repository." A nightly job is a scheduled task, so it is covered. A gentler variant that merely opens a pull request for someone to approve is covered as well, since the rule names both pushing and opening pull requests. The rule sits alongside the manual publishing process, in which a maintainer exports from a clean checkout of the private `main`, reviews the full diff, and commits and pushes by hand.